**One day of hourly Claude usage per page**

Hourly usage data from Anthropic's Admin API can be fetched so that each page lines up with one day. A day holds 24 one-hour buckets, so a request to `usage_report/messages` with `"bucket_width": "1h"` should ask for 24 buckets per page. Over three days, the client then reads three pages and ends up with 72 time buckets. The page size is controlled by the `limit` query parameter, written `"limit": 24` in a Python params dictionary, and it counts time buckets. An Admin API key (`sk-ant-admin...`) authorizes the requests.